A high-traffic travel booking assistant sends its tool definitions to Claude with each request. The team plans to attach sample calls to two tools and wants to estimate how much larger the requests will become.

In the Claude API, samples go in a tool's `input_examples` array, and since they are placed in the prompt, each one adds input tokens. An example with a few flat values costs about 100 tokens, and one containing nested objects costs about 200. Suppose the airport lookup gets three flat examples and the itinerary builder gets two nested ones. That is roughly 300 plus 400, or about 700 extra input tokens. Examples help most on tools with nested objects, optional parameters or format-sensitive inputs, so the team could reasonably keep them on the itinerary builder and rely on a clear description for the simple lookup.